**The Session Manager in the Zoom Plugin's Video SDK Unity architecture**

The Zoom Plugin is a partner-built Claude plugin, kept in the anthropics/knowledge-work-plugins GitHub repository, for planning, building and debugging Zoom integrations. Among its references is a concept file for Unity projects that use the Zoom Video SDK, located at `partner-built/zoom-plugin/skills/video-sdk/unity/concepts/architecture.md`. It describes six components: the Unity Scene + UI, the Session Manager Script, the Zoom Video SDK Unity Wrapper, the SDK Event Callbacks, the Token API and the Server JWT Signer.

The Session Manager Script sits at the center of this design. The Unity scene and its UI call into the Session Manager, and the Session Manager updates the scene in return, so the connection between the two runs in both directions.

Two paths lead outward from the Session Manager. The first goes to the Zoom Video SDK Unity Wrapper, which is the component through which the Unity project calls the SDK. The wrapper emits SDK event callbacks, and those callbacks flow back to the Session Manager, which then updates the scene and UI. This path forms a loop that begins and ends at the Session Manager.

The second path concerns credentials. The Session Manager calls a Token API, and the Token API relies on a signer that runs on a server and signs JWTs (JSON Web Tokens). Signing is therefore placed on the server side of the architecture. The plugin's design guidance states the matching rule for the client: "Avoid direct credential logic in Unity client."